Retrying on Claude Opus 4.8 after Claude Opus 5.5 refuses a request can cost either $0.625 or $0.05 (USD) for the same 100,000 tokens that had been read from cache, assuming the prompt count matches on both models. The higher figure is 5-minute cache write billing at $6.25 per million, which applies with no token. The lower one is cache read billing at $0.50 per million. These rates do not carry over to other models. The lower price requires a token from fallback credit, a Claude Platform beta.